**The real-time sentiment analysis example (Zoom plugin, RTMS skill)**

The real-time sentiment analysis example in the RTMS skill of the partner-built Zoom plugin listens for transcript segments with `client.onTranscriptData`, where `client` is an `rtms.Client` from `@zoom/rtms`. Each segment's buffer is decoded with `buffer.toString('utf8')` and pushed onto an array. Analysis runs in batches rather than per segment: when the array holds 10 segments, they are joined with spaces and handed to `analyzeSentiment`, the example's function that calls a sentiment API. The result is logged and the array is emptied.

```javascript
let recentTranscripts = [];

client.onTranscriptData(async (buffer, timestamp, metadata) => {
  const text = buffer.toString('utf8');
  recentTranscripts.push(text);

  // Analyze every 10 segments
  if (recentTranscripts.length >= 10) {
    const combinedText = recentTranscripts.join(' ');
    const sentiment = await analyzeSentiment(combinedText);
    console.log(`Sentiment: ${sentiment}`);
    recentTranscripts = [];
  }
});
```